**My `.mcp.json` lists Slack, so the ai-governance-legal setup interview should show it with a checkmark, right?**

Not on that basis. The cold-start-interview skill in Anthropic's ai-governance-legal plugin treats a connector listed in `.mcp.json` as *available* and one that is actually responding as *connected*. It instructs Claude to report ✓ only after a successful test, such as a simple MCP list or search call, and never from configuration alone. If there is no way to probe the connector, the status is ⚪, with a one-line how-to for confirming it. A missing connector gets ✗. The report takes this form:

```
✓ [Integration] — connected (tested)
⚪ [Integration] — configured but not verified. Open your MCP settings to confirm.
✗ [Integration] — not found. [Feature] will fall back to [manual alternative]. [How to connect.]
```